**Q: I've been developing on Wix for years. I figured the Wix connector for Claude has one generic docs search and that's it for documentation. Is that so?**

It has more than one. The Wix connector's listing in the Claude marketplace shows five separate documentation search tools:

- SearchWixWDSDocumentation
- SearchWixRESTDocumentation
- SearchWixSDKDocumentation
- SearchBuildAppsDocumentation
- SearchWixHeadlessDocumentation

Alongside those, the connector includes two full-docs reading tools, ReadFullDocsArticle and ReadFullDocsMethodSchema. As their names indicate, the first is for an article and the second is for a method schema. Added together, documentation accounts for seven of the connector's 12 listed tools: five for searching and two for reading.